**`disableAllHooks` and `sshHostCommands`**

`disableAllHooks` is the Claude Code settings key that disables hooks. Its effect extends to Claude Desktop's `sshHostCommands` entries, which run an organization's command-line tool to create a remote machine for SSH sessions. If you disable hooks with this key, you turn off those entries too, including the ones you deployed. Check the key before you roll out `sshHostCommands` to a team.